**I'd like to compare a couple of Claude models on the claude-cookbooks summarization eval, maybe with different output limits too. Where do I set that up?**

Use the providers section of `promptfooconfig.yaml`, the Promptfoo configuration file in the guide's `evaluation` directory. In the claude-cookbooks summarization evaluation, that section configures different Claude versions and their settings. It lets you test across multiple models, or test with varying parameters such as different `max_tokens` values or different effort settings. You also need to set `ANTHROPIC_API_KEY`, or the other keys required by the providers you select, before running the evaluation.